Which channel actually drove a conversion? How is spend pacing against budget? What does each campaign pay per acquisition, and what is the return on ad spend (ROAS) when blended across channels? These questions, together with week-over-week and month-over-month trends, are the ones that a Claude marketplace listing says can be put to Adspirer Marketing Analytics & Attribution, a read-only marketing analytics agent.